**Q: I turned on the Vertex AI API, so all the Claude models should be available to Claude Desktop now, right?**

Not yet. Enabling the API is a separate step from enabling the models. For Claude Desktop on 3P with Google Cloud's Agent Platform (formerly Vertex AI), open Model Garden in the Google Cloud console, find each Claude model you intend to deploy and click **Enable** on every one of them. Region matters as well, because model availability varies by region. Enable the models in the same region that you will set as `inferenceVertexRegion` in the app's configuration, so decide on that region before you go through Model Garden.